**Since the Agent SDK runs Claude Code under the hood, I was going to label my app's assistant "Claude Code Agent" and reuse that terminal-style ASCII art. Any issue?**

Both ideas are ruled out. A product built on the Claude Agent SDK may not call itself "Claude Code" or "Claude Code Agent", and it may not use Claude Code-branded ASCII art or other visual elements that imitate Claude Code. Your product is expected to keep a brand of its own and should not look as though it is Claude Code or any other Anthropic product. A permitted alternative is "Claude Agent". If you are unsure whether a name or design complies, the Anthropic sales team handles branding compliance questions at https://www.anthropic.com/contact-sales.